**Agent observability on the Claude Platform**

Observability, in the context of AI agents, means being able to see the individual steps an agent takes while it works. On October 14, 2026, Anthropic announced this capability for the Claude Platform in the form of OpenTelemetry traces, often abbreviated as OTel traces. A trace is a record of the operations that make up a piece of work.

Three surfaces of the platform were covered by the announcement: Claude Managed Agents, the Messages API, and Anthropic SDKs. A developer working with any of the three can send traces to any OTel tool and use them to follow each step an agent takes.

The contents of those traces map onto the way agents operate. After a destination has been added in the Claude Console, the observability tool receives every agent turn, every model call, and every tool use as a standard OpenTelemetry trace. The data includes latency, tokens, and IDs, so a developer reading it can see how long steps took and how many tokens were involved.

At the time of the announcement, OpenTelemetry traces on the Claude Platform were offered in public beta.